A junior credit analyst copied a revenue figure from the wrong fiscal quarter into a comparison table, and nobody noticed until a senior colleague tried to trace where the number came from. The cause was ordinary: hours of switching between websites and retyping values by hand.

Claude for Financial Services addresses this by connecting Claude to the data sources and tools that financial professionals use every day. With those connections in place, the analyst no longer has to juggle multiple browser tabs to collect figures. Source verification also improves, because responses from the connected data providers come with citations, and the risk of errors from manual data gathering goes down. The solution includes Claude Enterprise with specialized financial analysis capabilities. To use the data connections, the analyst's firm needs Claude for Financial Services and valid licenses for its chosen providers.